All requests in a city-council legislation tracker pass through one shared builder, and a teammate just made that builder enable a beta option. First requests work, but follow-ups to interrupted web research now sometimes return 400.

The option is Resumable Messages, a beta feature of the Claude API, and it changes how a `pause_turn` response is continued. That stop reason means the API paused its server-side tool loop on a long-running turn. Without the feature, a client continues by passing the paused response back as-is with the same tools. A request that enables Resumable Messages instead continues the paused response with its resumption token.

The tracker's follow-ups inherit the beta setting from the builder but carry no token, and a continuation that enables Resumable Messages without a token can return a 400 error. The follow-up code needs to supply the paused response's resumption token.